# Runbook: removing an encryption key registration

This runbook applies to Claude Platform on AWS organizations that use a customer-managed encryption key (CMEK). A registration records that an AWS KMS key ARN is registered with the organization.

**Permissions.** The operator needs the following `aws-external-anthropic` actions with `Resource: "*"`. External key actions are account-scoped, and a workspace ARN does nothing for them.

| Step | Route | Action |
| --- | --- | --- |
| Find the registration | `GET /v1/organizations/external_keys` | `ListKeys` |
| Inspect it | `GET /v1/organizations/external_keys/{id}` | `GetKey` |
| Remove it | `DELETE /v1/organizations/external_keys/{id}` | `DisableKey` |

Build `{id}` by URL-encoding the KMS key ARN. The remaining two actions, `RegisterKey` (`POST /v1/organizations/external_keys`) and `UpdateKey` (`POST /v1/organizations/external_keys/{id}`), are not needed for removal.

**If the removal is rejected.** `DisableKey` is refused while any workspace still uses the key. Attaching a registered key to a workspace is a workspace operation, authorized by `CreateWorkspace` or `UpdateWorkspace` rather than by a key action. Whoever attaches a key must also hold `kms:DescribeKey`, `kms:Encrypt`, and `kms:Decrypt` on it.

**After removal.** The key in AWS KMS is untouched. Despite the name `DisableKey`, none of these actions creates, changes, or disables a KMS key.

**Restricting who can run this procedure.** Although the route uses the HTTP `DELETE` method, a `Delete*` denial does not cover it. Neither `DisableKey` nor `RegisterKey` is matched by `Create*`, `Update*`, or `Delete*`. For roles that must not write under `/v1/organizations/external_keys`, deny `RegisterKey`, `UpdateKey`, and `DisableKey` by name.